**Q: My plugin defines `deploy-api` in `.mcp.json` and again in the manifest. I assumed `.mcp.json` wins because Claude Code reads it first. Correct?**

No, it works the other way. Claude Code does load `.mcp.json` from the plugin root first. It then loads each shape declared under `mcpServers` in `plugin.json`, in order, and a server name declared later replaces an earlier one. The manifest's `deploy-api` therefore takes the place of the one in `.mcp.json`.

Order inside an array follows the same rule:

```json
{
  "mcpServers": [
    "./mcp/servers.json",
    { "deploy-api": { "command": "node", "args": ["${CLAUDE_PLUGIN_ROOT}/server.js"] } }
  ]
}
```

Here the inline `deploy-api` comes last, so it replaces any server of that name in `./mcp/servers.json` or `.mcp.json`.